**Node backend, on-demand self-hosted worker**

*Our stack is TypeScript only. Which SDK methods verify the `session.status_run_started` webhook and then process the queue for a Claude Managed Agents self-hosted sandbox?*

Verify the delivery with `client.beta.webhooks.unwrap(body, {headers})`. Then drain the work queue with the poller and service each claimed item with `handleItem`:

```typescript
async function drain() {
  for await (const work of client.beta.environments.work.poller({
    environmentId,
    environmentKey,
    blockMs: null,
    reclaimOlderThanMs: 2000,
    drain: true,
    autoStop: false,
  })) {
    await client.beta.environments.work.worker({ workdir: "/workspace" }).handleItem({
      workId: work.id,
      environmentId,
      sessionId: work.data.id,
      environmentKey,
      workSecret: work.secret,
    });
  }
}
```

Call `drain()` as a detached promise after acknowledging the delivery, because a session run outlives the webhook timeout, and keep the process alive until it completes. Omitting `workSecret` makes sessions with memory stores fail at claim time.